**Core Maintainers in the MCP release process**

Core Maintainers, the project-wide technical leadership of the Model Context Protocol (MCP), hold specific decisions in each release. They accept or reject SEPs (Specification Enhancement Proposals), and any change after hard freeze needs their approval. A release manager who is blocked can escalate the decision to them. Core Maintainers also support the release managers by making sure they have the access and resources they need and by inviting them to Core Maintainer meetings.